Step 5 of the `/ip-clause-review` skill in Anthropic's claude-for-legal repository is the jurisdiction note. It instructs Claude to flag whether the agreement implicates any of four issues: moral rights, work-for-hire, implied license or patent indemnity exclusions. Claude is also to state which jurisdiction governs the agreement and whether the practice profile, the ip-legal plugin's record of the user's practice written by a cold-start interview, flags that jurisdiction as standard, escalate or never.